Whose Claude Code activity is being measured determines both the API and the key type. Calls to the Claude Code Analytics API need Admin API credentials, and its records cover only usage authenticated against the Claude Console organization. For people who use Claude Code as claude.ai users in a Claude Enterprise organization, the credential is an Analytics API key instead of an Admin API key, and the reporting comes from the Claude Enterprise Analytics API.